An infrastructure lead routes his company's Claude Code traffic through an internal gateway, set with `ANTHROPIC_BASE_URL`. He configured friendly names and descriptions for the models, but developers on older installs never saw them when choosing a model, so he posted a cheat sheet on the wiki.

Claude Code 2.1.118, released April 23, 2026, closed that gap. The `/model` picker began to honor `ANTHROPIC_DEFAULT_*_MODEL_NAME` and `_DESCRIPTION` overrides when a custom `ANTHROPIC_BASE_URL` gateway was in use. The asterisk marks a family of variables, and the `_DESCRIPTION` form is the counterpart of the name override.

He should have developers confirm 2.1.118 or later with `claude --version`, keep the override variables set alongside `ANTHROPIC_BASE_URL`, and open `/model` to check that his names and descriptions appear in the picker.